**Q: New here! Our company just turned on Claude in Slack, and I figured only the admins can change anything about it. A teammate says otherwise. Who's right?**

Your teammate is right. In Claude Tag, which is Claude working in your team's Slack channels on Team and Enterprise plans, control of settings is divided among three groups: admins, channel members, and users. The Claude Tag settings map lists every setting and says which of those groups controls it, so check it when you want to know whether a change is yours to make.

Organization-wide settings such as **Enable Claude Tag in Slack**, **Direct messages**, and **Model** sit at the top of the admin page at `claude.ai/admin-settings/claude-tag`. Initial setup is narrower: only an Owner of the Claude organization can pair a workspace and turn Claude Tag on.